Every request from Hannah's logistics agent returns successfully, yet she suspects that some follow-ups lose Claude's earlier reasoning after dispatchers edit a message. She wants a log line whenever it happens.

Her agent calls Claude Sonnet 5.5 through the Claude API with extended thinking, the `thinking-binding-controls-2026-08-01` beta header, and `thinking.block_binding.prefix_mismatch_behavior` set to `"drop_block"`. That setting discards a thinking block whose earlier conversation has changed, and the response records the drop in `input_transformations`. The Python SDK reads it this way:

```python
print(response.to_dict().get("input_transformations"))
```

An entry looks like this:

```python
{'type': 'thinking_dropped', 'path': 'messages.1.content.0', 'reason': 'prefix_binding_mismatch'}
```

The `path` locates the removed block, in this case the first block of the assistant turn, and the `reason` says it no longer matched its prefix. Logging these entries shows Hannah which answers Claude Sonnet 5.5 produced without its prior reasoning.